Each agent token in self-hosted Claude Managed Agents is signed for a single tool listing or tool call, and the next listing or call gets a new one. The token is a JWT that names the agent for an MCP server. Once sent, it remains valid until its `exp`, which by default is at most 5 minutes away. You stop an agent's tokens by removing the MCP server entry from the agent or by archiving the agent. Neither step invalidates a token that has already gone out.